**Known steps or a constrained interface**

Consider an app built with Claude whose interface limits users to a set of tasks, such as a page where they drop in an image of a metal part to get a 3D model. Consider also a problem where the developer can already imagine each step Claude should take. In both cases the recommended strategy is to call Claude through a predetermined sequence of steps, which is called a workflow.